A backend developer at a lab diagnostics company debugs a parser against files that contain protected health information (PHI). He normally works inside his editor and routes requests through the company's internal proxy for language models.

His Claude Enterprise organization has the unified HIPAA configuration. Under it, the Business Associate Agreement (BAA) covers Claude Code in the terminal only when members sign in with their Claude Enterprise account and Claude Code connects directly to Anthropic.

These setups are available but not covered, so PHI must stay out of them:

- Claude Code through a cloud provider, LLM gateway, or custom base URL
- The Claude Code extensions for VS Code and JetBrains
- Claude Code with a Claude Console API key, unless that Console organization has zero data retention (ZDR)

For this parser, he should use the terminal, sign in with his Enterprise account, and drop the gateway.